**Q: My dashboard tracks prompt size with `usage.input_tokens`. Since I enabled caching on the Claude API it shows tiny numbers, though I send a whole book. Are tokens going missing?**

They are counted in other fields. With prompt caching, `usage.input_tokens` does not reflect the full prompt size. In the Claude Cookbook's multi-turn example (August 14, 2024, claude-sonnet-4-5), it was just 3 on every turn. The remaining tokens, roughly 187,000, were reported under `cache_creation_input_tokens` when written to the cache or `cache_read_input_tokens` when read from it. Turn 1 showed 187,360 written, and turn 2 showed 187,360 read plus 36 written. Log all three fields, as in this Python SDK snippet:

```python
input_tokens = response.usage.input_tokens
cache_read = getattr(response.usage, "cache_read_input_tokens", "---")
cache_write = getattr(response.usage, "cache_creation_input_tokens", "---")
```